Six months from now, a company that sells inventory software to independent bookshops will review whether its new Claude API ticket router earned its place. The developer has searched for an absolute "good" number of tickets per agent and a "good" price per ticket, and found figures all over the map.

Two ticket routing criteria are framed as change after the new system goes in, so the useful comparison is with the company's own earlier numbers. Agent productivity is tracked as tickets resolved per agent per day or hour, with a 10–20 percent improvement as the aim. Cost per ticket is the average cost to resolve each support ticket. Benchmarks for it vary widely, but many organizations aim for a 10–15 percent reduction after implementing improved routing. The developer should gather both figures for the period before launch and recompute them at the review.